Turning on `sshHostProgramsPreinstalled`, the key that has Claude Desktop run preinstalled copies of its remote server and Claude Code for SSH remote sessions, narrows the set of usable hosts. The app refuses hosts that aren't Linux, and it refuses Linux hosts that have no version it accepts. A remote server that already runs on a refused host keeps running, along with the work under it, but a device with the key on can't connect to it.